Arctic Frost, Desert Rose, Tech Innovation, Botanical Garden and Midnight Galaxy are themes 6 through 10 in theme-factory, a skill in Anthropic's anthropics/skills repository for styling artifacts. The skill describes Arctic Frost as a cool and crisp winter-inspired theme and Desert Rose as soft and sophisticated dusty tones. It calls Tech Innovation a bold and modern tech aesthetic, Botanical Garden fresh and organic garden colors, and Midnight Galaxy dramatic and cosmic deep tones.